Access Transparency is Anthropic's audit record, delivered through the Compliance API, of human access to an organization's data by Anthropic personnel. It does not cover partner-operated platforms. The two excluded platforms are Amazon Bedrock and Claude Models on Google Cloud (Google managed). Customers who run Claude on either one should refer to that platform's own transparency controls.